Every Monday morning, a pest-control company's field assistant sees heavy use as technicians plan their week. At those hours, questions that a second model normally picks up come back refused.

The assistant runs `claude-opus-5-6` with server-side fallback, a beta on the Claude API (header `server-side-fallback-2026-07-01`) in which the API retries a refused request on another model. The developer reads `stop_details` and `usage.iterations` on one of the failed responses and sees that `recommended_model` names a model.

On a response that is still a refusal, a model name in `recommended_model` means that this model was rate limited or overloaded. There are two remedies. The client can send the same request directly to the named model, or the developer can raise that model's rate limits. Rewording the technician's question addresses a different cause, the one where a fallback model ran and declined too.